**When approval for customer-owned storage is paused or withdrawn**

Using your own Cloud Storage buckets with Claude on Google Cloud's Agent Platform depends on Anthropic's approval for the project. Should Anthropic pause that approval or take it back, the region leaves the storage control unapplied. Reading the project's data controls through the beta Claude API endpoint shows this as a `BetaGoogleManagedProjectStorageRegionSuspended` object, whose status type is `suspended`.